An agency prototypes museum exhibit microsites with Claude Opus 4.5. Staff add "make it look nicer" to each request and get uneven results, so the lead developer wants one reusable instruction.

Anthropic's prompting best practices include a system prompt snippet for this purpose, enclosed in `<frontend_aesthetics>` tags. It begins by naming the failure directly:

```text
<frontend_aesthetics>
You tend to converge toward generic, "on distribution" outputs. In frontend design, this
creates what users call the "AI slop" aesthetic. Avoid this: make creative, distinctive
frontends that surprise and delight.
```

After that opening, the snippet gives concrete direction in four areas: typography, color and theme, motion, and backgrounds. It then lists generic aesthetics to avoid and ends at the closing `</frontend_aesthetics>` tag. The developer puts the complete snippet in the system prompt, so every exhibit request carries the same design brief.